Which cases should supply the number reported after tuning a Claude app on an eval? They should be ones whose transcripts played no part in choosing the changes. In the claude-api skill's hill-climbing workflow, an analyzer studies transcripts each round and naturally repairs exactly the failures it sees, so a score measured on those same prompts reflects overfitting. Holding some prompts out of the analyzer's view keeps the headline honest, and the step that does so is splitting the prompt set.